**An organization's write can be classed as a person's**

In Claude Code, an organization's plugin's environment write reaches the organization's hooks, while a person's plugin's write does not, so attribution matters. If a hook altered the value before the write was made, or the write happened while serving a person's plugin or inside a call such a plugin raised, it is attributed to the person. Built-in CLI plugins are also classed with a person's plugins for this purpose, apart from one in its seat: `sec-default`, whose README states these rules.